Moving someone from one Claude Enterprise (claude.ai) group to another through the Admin API involves taking them out of the old group and adding them to the new one. You can read either group's member list to confirm the result. The group member endpoints do this work, with removal, addition and reading shown in order:

```
DELETE /v1/organizations/rbac_groups/{rbac_group_id}/members/{user_id}
POST   /v1/organizations/rbac_groups/{rbac_group_id}/members
GET    /v1/organizations/rbac_groups/{rbac_group_id}/members
```